**My approach has been to paste in everything I can think of, on the theory that more background always helps Claude. Is that right?**

No. The general rule taught in Claude Academy's AI Fluency for Scientists (beta) course points the other way: give Claude the least amount of context it needs to do the task well. Context is everything Claude reads before replying, including your message, the conversation and attached files.

There is a floor and a ceiling. Provide enough that Claude can judge what is relevant to your work, and stop before the detail starts to bias its answer. Finding that amount takes judgment, and you get better at it over time.